**How to trace customer data through a vendor AI contract with vendor-ai-review**

These steps follow the data-related checks that the vendor-ai-review skill, part of the ai-governance-legal plugin in Anthropic's claude-for-legal repository, assigns to Claude.

**Step 1: Read the training clause.** Determine whether the vendor uses your inputs to train, fine-tune or improve models. Look for an explicit opt-out or prohibition, and record whether training is opt-in or opt-out by default.

**Step 2: Test confidentiality.** Confirm whether prompts, documents and data are confidential. Search for "quality review" or human-review carveouts that would let vendor staff read inputs.

**Step 3: Locate the data.** Find where it is processed and where it goes for inference. Then check what happens to it when the agreement terminates and what deletion timelines apply.

**Step 4: List sub-vendors.** Ask whether sub-vendors supply the model, whether they are disclosed, and whose terms govern.

**Step 5: Classify the vendor.** The stacked-vendor accountability check separates model providers (Anthropic, OpenAI, Google and Meta are the examples) from deployers of someone else's model, such as a SaaS wrapper of Claude, ChatGPT or Gemini, and from resellers of infrastructure-hosted foundation models (Anthropic-on-Bedrock, Claude-on-Vertex, OpenAI-on-Azure). With a deployer or reseller, the upstream model provider's terms are in play alongside the contract under review. The instruction is: "Do not review the two contracts in isolation."

**Step 6: Follow the commitments upstream.** For a stacked vendor, identify whose terms govern training on inputs, retention and safety, and who is contractually liable for model behavior. Check whether each upstream commitment, such as "no training on inputs", is flowed down to you or remains between the vendor and its provider only. Flag any clause in which one party disclaims responsibility for the other, and see whether the counter-party's contract closes that gap.